# How to run `/ip-legal:clearance` before configuring a practice profile

The `/clearance` skill belongs to the ip-legal plugin in Anthropic's claude-for-legal GitHub repository. It produces a first-pass trademark triage, never a clearance opinion. Normally it reads a practice profile, a configuration file describing the user's role and jurisdictions, but it can also run without one.

**1. Start the skill.**

```
/ip-legal:clearance
```

**2. Say "provisional."** When the profile is unconfigured, this word starts a normal run on generic defaults: middle risk appetite, lawyer role, US jurisdiction (USPTO plus common-law) and no playbook. With no playbook there is no position list to match against, so the skill has Claude do the full analysis.

**3. Answer the intake.** Five questions arrive together, once:

- the proposed mark, with exact spelling, any stylization, and whether it is a word mark, logo or both;
- the goods or services offered under it;
- the Nice classes (the international classes for goods and services), which Claude suggests and confirms before searching if you do not know them;
- the jurisdictions, such as US, EU, UK, Madrid or specific countries, defaulting to the profile's `Registered in` entry if you name none;
- how the mark will appear in use, including taglines, adjacent product names, trade dress or design elements.

**4. Be concrete about the goods.** An answer like "platform" or "AI tool" draws one follow-up asking whether customers see a consumer mobile app, an enterprise API, a physical product or a service. The classes turn on that answer.

**5. Read the tags.** The reviewer note and every finding block carry `[PROVISIONAL]`. The output ends by recommending `/ip-legal:cold-start-interview`, which takes about 2 minutes and calibrates later runs to your playbook, jurisdiction and risk appetite.